Rafael builds internal tools for an architecture firm. His team relies on a few Claude Code add-ons that live in a Git-hosted catalogue, and he wants them present when Claude Code runs in a GitHub workflow.

The Claude Code Base Action (`anthropics/claude-code-base-action`) can install them through two inputs. The `plugins` input lists the names of Claude Code plugins to install. The `plugin_marketplaces` input lists the Git URLs of plugin marketplaces to install. Both lists are newline-separated, which means one entry per line.

Rafael puts the Git URL of his team's marketplace in `plugin_marketplaces` and writes each plugin name on its own line in `plugins`. Both inputs are optional and default to an empty string, so a workflow that needs no plugins can leave them out.